A better employee experience, business results, and improved customer relationships are the three effects that Impel's CMO credits to the company's use of Anthropic's models and tools. In his view, they match the impact Impel has with the dealers it serves, since its whole business is "bringing highly specialized vertical AI solutions to dealers and OEMs." The executive is Rob Murphy, who regards Impel's internal Claude effort as a reflection of its dealer pitch, as reported in Anthropic's customer story.